A coworking-space chatbot vendor pushes new caps to forty workspaces in a loop. Three updates fail, two with status 400 and one with 404, and the developer needs to know where to look.

The Set Workspace Rate Limits endpoint of Claude Platform's Rate Limits API, which is not available on Claude Platform on AWS, separates the causes.

A 400 error means that the request is invalid or the workspace is archived. The API checks the whole request before changing anything, so a single invalid entry in `limits` fails it with nothing changed, valid entries included. Fix the entry, or drop the archived workspace from the loop.

A 404 error means that the workspace isn't found, or that `rate_limit_id` names a group the workspace can't use. Listing that workspace with `include_inherited=true` returns the groups for which limits can be set.